**Editing `networkPolicy.egress.mcpServers` without touching other entries**

`networkPolicy.egress.mcpServers` in the Helm chart of a Claude Enterprise MCP tunnel can hold a temporary entry for your HTTP forward proxy while a running stack moves over to it. When you finish the egress policy, that entry is removed, and it is the only thing removed. Everything else under the value stays as it is. The removal belongs to a change that ends the pods' direct route to Anthropic, so it happens only after each pod is shown to use the forward proxy.